**Did AES have to adopt Google Cloud from scratch in order to use Claude?**

No. AES was already using Google Cloud, and Anthropic's case study says that familiarity sped up development and deployment of its Claude-powered safety audit solution. Dr. Marwan Sherri, Data Scientist at AES, explained: "We're very familiar with Google Cloud. To launch anything through Google Cloud, we need an API call integration so we can integrate the tool inside Google Cloud with the project-based configuration to solve related issues like permission levels or the service account." Because AES already worked on the platform, the case study describes the integration as seamless.